A developer on an expense-tracking app has written recovery code for Claude replies that don't fit the receipt schema, but the failure is too rare to observe. She wants to provoke it.

With structured outputs on the Claude API, an impossible schema can force the stop reason `schema_enforcement_failed`. She sends a short prompt to a model that returns this stop reason, which is a feature of models later than Claude 5.5, with this raw JSON schema:

```json
{
  "type": "object",
  "properties": {
    "next": { "$ref": "#" }
  },
  "required": ["next"],
  "additionalProperties": false
}
```

Every object has to contain another object, so no JSON satisfies it. She sets `max_tokens` to 1,024 or more, because a lower value can end the request at the token limit first. The setting is `maxTokens` in Java and PHP, and `MaxTokens` in C# and Go.